**Recipe: a Java tool that marks its own output for prompt caching**

*Goal.* Have the Java SDK's tool runner (beta) send Claude a tool result that carries a cache marker.

*Constraint.* The runner wraps whatever a tool returns in an outer `tool_result` block, and it currently has no way to set `cache_control` on that wrapper. The Go runner has the same gap. In both languages the marker goes on the inner text block, from within the tool's own function.

*Step 1: describe the input.* A plain class defines the parameters, and two annotations supply the descriptions.

```java
@JsonClassDescription("Search documents for relevant information")
static class SearchDocuments {
    @JsonPropertyDescription("Search query")
    public String query;
}
```

*Step 2: attach behavior.* `BetaRunnableTool.of` joins the class to a lambda. Return content made with `ofBlocks()`, not `ofString()`, so that there is a text block on which to set `cacheControl`.

```java
BetaRunnableTool searchDocuments = BetaRunnableTool.of(SearchDocuments.class, input -> {
    String passages = "..."; // lengthy search output
    return BetaToolResultBlockParam.Content.ofBlocks(List.of(
        BetaToolResultBlockParam.Content.Block.ofText(
            BetaTextBlockParam.builder()
                .text(passages)
                .cacheControl(BetaCacheControlEphemeral.builder().build())
                .build())));
});
```

*Step 3: register and iterate.* The tool joins the request through `.addTool(...)`. Passing those parameters to `toolRunner` yields a `BetaToolRunner`, which produces `BetaMessage` objects in a `for` loop.

```java
AnthropicClient client = AnthropicOkHttpClient.fromEnv();

BetaToolRunner runner = client.beta()
    .messages()
    .toolRunner(MessageCreateParams.builder()
        .model(Model.CLAUDE_OPUS_5_6)
        .maxTokens(1024)
        .addUserMessage("Which documents cover the release process?")
        .addTool(searchDocuments)
        .build());

for (BetaMessage message : runner) {
    IO.println(message);
}
```

*Result.* The loop body only prints. All of the caching logic sits in step 2, where the nesting runs from `Content.ofBlocks` to `Block.ofText` to the `BetaTextBlockParam`.